On macOS, Windows, and Linux alike, Claude Desktop on Claude for Government can be limited to starting Code sessions in approved folders, with Claude's file reading and editing tools refusing anything elsewhere. Files Claude Code keeps for the session and reads of plugin files are still allowed. The setting that produces this behavior, when an administrator configures it, is **Allowed workspace folders** on the Config page.